A clean startup after upgrading to the `anthropic` Python SDK 1.x says nothing about whether HTTP monitoring and stubbing still cover the SDK. Version 1.x uses `httpx2`, a fork of `httpx`, so tools that work by patching the old `httpx` module load normally yet no longer see the SDK's requests, and they raise no loud failure. Unless `httpx2.alias_httpx()` has run before their import, this affects OpenTelemetry's `HTTPXClientInstrumentor`, Sentry's `httpx` integration, `respx`, `pytest-httpx` and `vcrpy`.